A commercial greenhouse operator has an internal assistant that summarizes irrigation logs on Claude Platform on AWS, and its developer is drafting a rollout plan for an extra safeguards beta. The first line of the plan reads "agree to terms, then start," and she wants to know whether that is enough.

It is one of two conditions. Access to Enterprise Frontier Safeguards (EFS), which is in beta, arrives only after the organization accepts the EFS terms and Anthropic has a record that the organization doesn't process protected health information (PHI). The plan needs a line for each. That record also has a cost: it rules out HIPAA readiness for the organization. A company with both a Business Associate Agreement and Legacy Zero Data Retention shouldn't make this confirmation for its current organization, and should use EFS in a new one.